Before a release, a team making a chess tutoring app compares its agent's runs across several days, but a colleague edits the agent's instructions midway and the comparison stops being fair. In Managed Agents on Claude Platform, an update that changes an agent creates a new version, and each version is immutable. A session, meaning one run of the agent, can be pinned to a specific version.

In the Go SDK, the typed `OfBetaManagedAgentsAgent` variant of `Agent` carries both the ID and the version number:

```go
session, err := client.Beta.Sessions.New(ctx, anthropic.BetaSessionNewParams{
    Agent: anthropic.BetaSessionNewParamsAgentUnion{
        OfBetaManagedAgentsAgent: &anthropic.BetaManagedAgentsAgentParams{
            ID:      agent.ID,
            Version: anthropic.Int(agent.Version),
        },
    },
    EnvironmentID: environment.ID,
})
```

`agent` is the object returned by `client.Beta.Agents.New`, and `environment` already exists. Go SDK 2.16.0 and earlier name the field `OfBetaManagedAgentsAgents`, with a trailing "s".